Marcus added a write tool to his OAuth-protected MCP server. Callers whose token covers only reading should receive a `403 insufficient_scope` response. He wants to see that refusal for himself, and afterwards to test how a client recovers from it.

The MCP Inspector web client lets him choose between the two with **Insufficient-scope response**, found under **OAuth Settings** in the server's Server Settings. The option decides whether a `403 insufficient_scope` triggers step-up authorization or surfaces the error. Marcus first has it surface the error, calls the tool, and checks the status, headers and body in the **Network** tab, which is shown for HTTP and SSE servers. He then switches the option so that the same response triggers step-up and calls the tool again.